A connection to www.easygerber.com and a component for working with circuit boards are the two things that come with the EasyGerber plugin in the Claude marketplace. The connection is supplied by the connector called Easygerber. Board work is handled by the second component, whose name differs only in capitalization: easygerber. Together these two items are everything the EasyGerber listing shows as included.